Tomasz administers a few Linux workstations and is preparing them to install Claude Code packages through apt. Retyping the step that downloads the apt signing key, he dropped the leading `sudo`, and the command failed with `curl: (23) Failure writing output to destination`.

From a command that saves a download, `curl: (23)` means curl couldn't write the file; the wording `client returned ERROR on write` means the same. For the apt signing key, the fix is to copy the download command again from the install steps, `sudo` included. This holds whether the key is for Claude Code packages or for the desktop app.

He should also check the folder in that command's key path. If it doesn't exist, he creates it with `sudo install -d -m 0755` followed by the folder's path, where `<folder>` stands for that path:

```bash
sudo install -d -m 0755 <folder>
```